**Requests in Claude Organization settings**

**Requests**, in **Organization settings** of a Claude Team or Enterprise organization, is where members' requests to publish a plugin wait. Approving or denying one takes an Owner or Primary Owner. On Enterprise, a member whose custom role includes managing the organization's libraries can review requests too. One limit applies to every reviewer: nobody can review a request they submitted themselves.